**Q: Do I have to start the agents in Cosmos by Harness by hand every time, and will they keep pinging my team?**

No on both counts, according to the product's Claude Marketplace listing. Agents in Cosmos by Harness wake on events. The listing gives two examples of an event: a ticket being assigned and a pull request opening. Once an event occurs, the agents do the work. Your engineers are brought in only at the checkpoints that you set, so the points where the team gets involved are your choice as the customer.